A closing summary of 3–5 sentences drawn solely from the document, page or section references where they can be given, and figures left exactly as reported with their units and period labels: these are requirements placed on each Claude Haiku 5.5 sub-agent reading an Apple earnings report. Its tables use five columns (Metric, Current Quarter, Prior-Year Quarter, $ Change, % Change), and its headings mirror those of the prompt. Claude Opus 5.5 wrote these rules under "Output format" in the sample prompt displayed by "Using Haiku as a sub-agent", the March 13, 2024 Claude Cookbook recipe.